**Q: `token_endpoint_auth.type`: allowed values?**

There are three. On an `mcp_oauth` credential in a Claude Managed Agents vault (beta), `refresh.token_endpoint_auth.type` tells Anthropic how to authenticate the call that refreshes an expired access token.

| Value | Meaning |
|---|---|
| `none` | The OAuth app is a public client. |
| `client_secret_basic` | The client secret is sent with HTTP Basic authentication. |
| `client_secret_post` | The client secret is sent in the POST body. |

The object sits inside the `refresh` block of the credential's `auth`. For a provider that reads the secret from the POST body, the entry is:

```python
"token_endpoint_auth": {"type": "client_secret_post", "client_secret": "abc123..."}
```